`kubectl delete secret` removes a compromised MCP tunnel's stored credentials on a Helm install for Claude Enterprise. Edit the first command so that it names every Secret you found for a token, certificate authority (CA), or certificate, along with `mcp-tunnel`:

```bash
kubectl -n mcp-tunnel delete secret mcp-tunnel tunnel-connect
kubectl -n mcp-tunnel get pods,secrets
```

The second command is the check. Its list should show nothing from this install, except any renewal pods that stay on Argo CD.